**Q: I'm new to the TRES Finance plugin for Claude Code. Once I pass the standard export parameters, every report should generate fine, right?**

Not quite. The plugin's tres-report-create skill always sends four export parameters (`exportFormat`, `exportName`, `currency` and `outputFormat`), but it singles out three reports that need more. `ROLLUP_BREAKDOWN` needs the rollup parent hashes to decompose, `COST_BASIS_INVENTORY` needs exactly one asset class, and `ARCHIVED_BALANCES` needs an existing commit snapshot for the target date. When those extras are missing, the result depends on the report: the rollup breakdown comes back empty, the cost basis inventory finishes with an error, and the archived balances export stays pending.